The research roadmap in Claude Academy's literature review example was a Word document that Claude created after searching PubMed on the gut-brain axis and mood disorders. It contained a visual landscape overview showing how the papers distribute across study types. Each priority paper had a detailed profile with a relevance rating and key findings. Categories were color-coded, and space for the researcher's notes ran throughout. Claude designed it as a professional research tool for use across the whole review process.